**Claude gave me an answer I'm not sure about. Is there a way to see how it got there?**

There is, when thinking is enabled in the Claude app. Thinking is the setting under which Claude works through its reasoning before responding. While it's enabled you'll see a "Thinking" indicator with a timer showing how long Claude has been processing, and an expandable "Thinking" section above Claude's response. Click that section to read a summary of Claude's thought process and its problem-solving approach. Reviewing the summary can be valuable for verifying how Claude arrived at its conclusion, which is the check you're after.